**Questions about changing a live Sign in with Claude app**

Sign in with Claude is in beta. These answers concern an OAuth app that is already live through the Claude Console's standard review path. A *proven domain* is one whose control you've verified with a DNS record, and a *redirect URI* is where the browser returns after sign-in.

**Can I add a redirect URI without a review?** Yes, in two ways. A URI on `localhost`, `127.0.0.1`, or `[::1]` starts none and, outside a review, requires no proof. A URI under the same proven domain as the homepage or a registered redirect URI also starts none, provided that the new URI and the homepage are each on a proven domain.

**What about cleaning up the list?** Removing or reordering URIs starts no review and, when none is running, needs nothing proven.

**The app is already under review. Do those answers hold?** The proof requirements become stricter. Any edit to the redirect URIs then depends on the homepage being on a proven domain, and every new URI that isn't local needs a proven domain as well.

**Must I prove the URIs that I registered earlier?** No. Registered URIs need no proof during the review.

**I want to change the app's name. What is required?** A new name sends a live app back to review, and sending a change for review requires a homepage on a proven domain. That requirement is waived only when the change consists solely of removing the homepage or logo.